**Connect to Claude** and **Add** are the two labels that the connect button can have on a connector's page in the Claude Connectors directory. The user selects whichever one the page shows to begin linking Claude to that outside app or service. Some connectors ask for details first, such as a server URL or the region the account is hosted in, and the user enters them and continues. On Team and Enterprise plans, what appears depends on whether the connector has been added for the organization.